**`onFailure` left unset on a `PreToolUse` hook**

`onFailure`, when not set on a `command` or `http` `PreToolUse` hook, gives two different outcomes for a tool call from code. This holds on Claude Code v2.1.329 or later in Code Mode, the experimental feature in which Claude writes JavaScript to make tool calls. If the hook times out, the call is refused. If the hook fails another way, such as a missing script, the call goes on to permission checks, with rare exceptions.